A developer at a warehouse-robotics company wrapped all provisioning calls in a helper that retries on any error. One of those calls creates a workspace already linked to the company's Amazon S3 bucket, and today it returned `workspace_created_incomplete`.

That code needs an exception in the helper. The call is an Admin API Create Workspace request with customer-owned storage, the Enterprise Frontier Safeguards (EFS) feature, in beta, that keeps a workspace's Sealed Safety Data in your own bucket. When it returns `workspace_created_incomplete`, the workspace exists, so don't send the request again. Stop the retry loop and move on to troubleshooting the workspace that was created.

Other codes on the same request mean the opposite. With `authorization_check_unavailable`, for example, the workspace isn't created, and you resend after waiting the number of seconds in the `Retry-After` header. The helper should branch on the error code before it decides to retry.